To tidy up user input, the admin panel of a quiz-night hosting tool rejects any model name containing characters other than letters, digits and hyphens. Now nobody can save the setting for Claude Haiku 4.5.

The validator is too strict for Claude Models on Google Cloud (Google managed). Five of its Agent Platform model IDs end in an `@` followed by a date:

| Model | Model ID |
| --- | --- |
| Claude Haiku 4.5 | `claude-haiku-4-5@20251001` |
| Claude Opus 4.5 (deprecated) | `claude-opus-4-5@20251101` |
| Claude Opus 4.1 (deprecated) | `claude-opus-4-1@20250805` |
| Claude Opus 4 (deprecated) | `claude-opus-4@20250514` |
| Claude Sonnet 4 (deprecated) | `claude-sonnet-4@20250514` |

The developer allows `@` and stores `claude-haiku-4-5@20251001` exactly as written. Of the five, only Haiku 4.5 isn't marked deprecated, so the panel flags the other four. Google sets their retirement dates on this offering.